An online shop generates product descriptions with Claude, and its developer guesses whether each one is finished by checking for a final period. The check misfires, and it says nothing about why a reply ended.

Claude API responses carry a `stop_reason` field that states why the model stopped generating, read in the Python SDK as `response.stop_reason`. It has seven values:

| Value | Meaning |
|---|---|
| `end_turn` | Claude finished naturally |
| `max_tokens` | The `max_tokens` limit was hit |
| `stop_sequence` | A custom stop sequence was hit |
| `tool_use` | Claude wants to call a tool |
| `pause_turn` | The model paused and can be resumed |
| `refusal` | Claude refused for safety reasons |
| `schema_enforcement_failed` | Output never matched the schema |

Branching on this field replaces the punctuation check, and the shop can log the value beside each description.